**Missing repositories with no error on a self-hosted server**

A session on a self-hosted Claude Managed Agents server can run without its repositories while the client sees no error. This happens when the session is served by the local experimental worker, which doesn't clone them. Two further properties confine that worker to experiments: a single process executes the tools for all sessions, and the environment key is held by the worker itself. The worker in question is the one started locally with the `ant` CLI command `ant beta:worker poll`.